An agent running through a Managed Agents deployment sometimes needs stored credentials while it works. Such credentials are kept in vaults, and the deployment lists by ID the vaults available to the agent in every session it creates. Up to 50 can be listed, and the list may be left out altogether. In the beta Claude API, this list is the `vault_ids` parameter of the Create Deployment call, `POST /v1/deployments`.

```json
"vault_ids": ["<vault_id>"]
```